Each clue submitted to a crossword helper stands alone, so the reasoning spent on 12-across is useless for 30-down. The developer wants every fresh clue to arrive without old deliberation attached, yet prefers not to strip anything from the stored chat.

Thinking block clearing on the Claude API handles this on the server. It is the `clear_thinking_20251015` strategy of context editing, currently in beta. In the Python SDK:

```python
response = client.beta.messages.create(
    model="claude-opus-5-6",
    max_tokens=16000,
    messages=messages,
    betas=["context-management-2025-06-27"],
    context_management={
        "edits": [
            {
                "type": "clear_thinking_20251015",
                "keep": {"type": "thinking_turns", "value": 1},
            }
        ]
    },
)
```

The single slot goes to the assistant turn in progress. When the request ends with a message that starts a new turn, such as a new clue, thinking is cleared from every earlier assistant turn. A user message containing only `tool_result` blocks continues the current turn instead. Clearing invalidates the prompt cache at that point.